Six of eight common website fixes are rated high impact, though the work involved differs. Unblocking crawlers, correcting wrong facts and adding schema.org structured data take small effort; completing business listings takes medium effort; rewriting thin content takes large effort; and the effort to fix content that renders only in JavaScript varies. The remaining two, publishing llms.txt and fixing titles and meta descriptions, are medium impact and small effort. These ratings come from the audit checklist of the seo-ai-visibility skill in Anthropic's Small Business plugin.